**Q: PR Steward quit halfway through a bot's PR and mentioned using up a limit. If I restart it, does it have anything left to work with?**

It does, because a restart comes with the full limit. Claude Code's PR Steward posts this comment on a GitHub pull request that another service's bot opened, once it has used up the repository's limit for that kind of pull request:

```text
Claude PR Steward: I've used up this repository's limit for a bot's pull request, so I've stopped.
```

From here you have two choices. You can finish the work yourself, or you can comment `@claude steward` so that PR Steward starts again with the full limit.